A general counsel at a private robotics company needs directors to approve an officer appointment without holding a meeting. The board signed off on similar wording last year, and he would like to start from it.

The /written-consent skill in the corporate-legal plugin (Anthropic's claude-for-legal repository) searches a repository of executed written consents at runtime for the closest prior consent. It uses that consent as the substantive starting point, not just for format but for resolution language already approved for that type of action. During the cold-start interview he says where the repository lives: a folder path, Google Drive folder, SharePoint library or Box folder.

Without a centralized repository, he would upload 3–5 prior consents for format learning. The skill still works that way, but it has no precedent search until a repository is set up.